**I assumed every decision in the MCP Filesystems Working Group goes to the whole group. Can the leads really close a SEP on their own?**

Yes, provided the SEP falls within the group's scope. The WG Leads of the Model Context Protocol (MCP) Filesystems Working Group triage and close in-scope SEPs (specification proposals) autonomously, on the condition that they document their rationale. Two other matters are also theirs alone: meeting logistics and scheduling, and the prioritization of proposals within the group. The documented-rationale requirement is attached only to SEP triage and closure. Their autonomy does not cover technical design within scope, which needs consensus of the working group.